Thinking titles replace the summary in each thinking block of a Claude Messages API response. A title is a short status line about what Claude is working on, whereas a summary shows the reasoning. Since the titles occupy the summary's place, one request receives titles or summaries and never the two together. The feature is in beta and is selected on a streamed request by setting `thinking.display` to `"titles"`.